**In-place re-grading after a new metric appears**

In-place re-grading scores the existing variants of a `/claude-api hillclimb` run again, so that old and new versions of the Claude-powered app are compared apples-to-apples. It is required when a metric computed mid-loop in a scratch script changes which variant would be picked. The full sequence has four parts:

1. Add the metric to the runner's grader so every row carries it.
2. Declare it in `_state.json` under `metrics`.
3. Re-grade the existing variants in place.
4. Rebuild the report and the status table.

The recommendation waits until all four are done.